LG CNS, the IT services arm of LG Group, receives migration requests that follow a pattern. Customers ask to move stored procedures over 10,000 lines long to a modern database, to rebuild Oracle Forms screens in React, or to retire MiPlatform. MiPlatform refers to proprietary UI platforms that dominated Korean enterprise IT two decades ago and have reached end of service. Hyosup Bae, Director and Head of Build Center at LG CNS, said: "From the customer's perspective, modernization is clearly necessary, but cost, timeline, and quality risks make it difficult to initiate."